**Q: We keep everything in Notion, and my partner likes Canva. Can the tax-prep packet land in one of those, and what happens if the connection isn't set up?**

Yes, when the stored output preference says so. For a preference of docx, md, notion or canva, the tax-prep skill in Anthropic's small-business plugin delivers the same content in that form. The docx and md preferences produce a DOCX or markdown file. A Notion page is created via the connector, goes to a named destination, and never overwrites. A Canva Doc is created via the Canva connector as a new design each run, named with the date, with tables turned into lists. If Notion or Canva is not connected, Claude falls back to the visual artifact, an HTML page, and says that is why.